Gains on the train cases, the ones read while iterating, do not crown a new leader when hill-climbing a Claude app on an eval. Only a higher test score does that. If round 3 improves train but lands below round 1 on test, round 1 stays on top. The loop still notes that round 3 happened by recording its number. Both pieces of bookkeeping, the current round and the leading result, are kept in `_state.json`, with the leader stored under `best`.